**MCP prompts**

An MCP prompt is a saved message that an MCP server offers to the people who use it. Claude Code and the Claude app both list a server's prompts in a menu, so a person can send the saved message by picking it rather than typing it out. A server built for booking meeting rooms, for example, can hold a complete booking request as a prompt next to its booking tools, and anyone on the team can choose it from the menu.